**Sample email: reporting an eval audit that found nothing**

A support team routes tickets with a prompt on the Claude API and keeps an eval, a scored set of test cases, to compare prompt versions. A colleague audited the eval before a round of prompt changes and sent this message.

> Hi Mara,
>
> I went through the cases, the harness that runs them, the metrics and the grader. I also checked whether the set has enough resolution for the gain you want to detect. Everything passed, and I have no concerns to raise.
>
> There are two habits that I suggest after every audit, including clean ones.
>
> The first is to let the suite evolve. When production shows a kind of failure the set doesn't cover, write a case for it. When items saturate and stop separating one prompt from another, make them harder. If the judge (the model that scores outputs) drifts, calibrate it again.
>
> The second is an occasional outside read of the labels. Hand a strong model the cases, the rubric and a few graded transcripts, and ask it where a reasonable person would disagree with the label.
>
> Both are your call.

**Notes on the message**

The opening paragraph ends without a list of minor complaints. A clean result is a valid outcome of an eval audit, and an auditor should not manufacture concerns to fill the page.

The two habits are not findings, because nothing in this eval prompted them. Maintaining the eval as a living suite and reviewing its labels periodically with a strong model are worth suggesting whether an audit turns up serious defects or none.